**`description` body parameter (Update a Memory Store, Claude API beta)**

`description` is an optional body parameter, typed as string or null, on the Claude API's beta Update a Memory Store endpoint (`POST /v1/memory_stores/{memory_store_id}`). It gives the memory store, a named container for agent memories, a new description. The text can be up to 1,024 characters long (`maxLength: 1024`). An empty string clears the existing description.

```json
{"description": "Notes the agent keeps about the billing project"}
```